Omar's setup script saves whatever text a user types into his Claude Code plugin's configuration, and one tester enters a phrase containing quotation marks. The plugin-settings skill in plugin-dev lists this under security considerations: when a settings file is written from user input, the input should be sanitized. Its example uses `sed` to put a backslash before every double quote, then writes the result as a quoted value in the YAML frontmatter, the block between the `---` markers. `STATE_FILE` is the settings path, for example `.claude/my-plugin.local.md`:

```bash
# Escape quotes in user input
SAFE_VALUE=$(echo "$USER_INPUT" | sed 's/"/\\"/g')

# Write to file
cat > "$STATE_FILE" <<EOF
---
user_setting: "$SAFE_VALUE"
---
EOF
```

The file receives `SAFE_VALUE`, the escaped version, in place of the raw `USER_INPUT`.